**Could a read-only inventory script list all our vaults and their credentials without pulling secrets into its output? Platform is Claude Models on Google Cloud (Anthropic managed).**

Yes, and `roles/claude.viewer` (Claude Viewer) is sufficient. The script uses two Google Cloud IAM permissions, both part of that role:

```
GET /v1/vaults                                          vaults.list
GET /v1/vaults/{vault_id}                               vaults.get
GET /v1/vaults/{vault_id}/credentials                   vaults.get
GET /v1/vaults/{vault_id}/credentials/{credential_id}   vaults.get
```

`vaults.list` enumerates the vaults. `vaults.get` reads one vault, lists its credentials and reads a single credential. Secret values stay out of the responses, because Claude Models on Google Cloud (Anthropic managed) never returns a credential's secret fields. Switching to `roles/claude.user` or `roles/claude.admin` would not expose them either.